**Review notes: a ticket that closes the sandbox key cleanup too early**

*Context.* A team runs Claude Managed Agents (beta) sessions in a `limited` cloud sandbox, where the Claude API rejects some calls. Their ticket reads: "Migration finished. A contractor organization's API key is deleted. One key remains, owned by a partner organization on our trusted list. It is stored in a vault, so no further action is needed."

*What is correct.* Deleting the contractor's key matches the migration steps, which remove API keys that other organizations own. It is also expected that the partner's key is still present. A trusted organization is one that an admin has added under **Trusted organizations for sandboxes** on the Security page of the Claude Console, and the migration leaves its keys alone. It does the same for keys of the organization that runs the session.

*First objection: "no further action."* The partner's key still needs a follow-up job. Move the Claude API calls that use it out of the sandbox, then remove the key. Until that happens, calls made with the partner's credentials follow the partner's data retention, encryption, and region settings, and they fall outside the agent's tool settings, approvals, and budget.

*Second objection: "stored in a vault."* The location of the key does not change the advice. Keys from a trusted organization, like keys from the session's own organization, should be removed even when a vault holds them.

*Requested change.* Close the migration ticket, and open a second one for the partner's key. List each remaining call with its new home, such as CI, a team server, or a narrow custom tool that the application runs. Make removal of the vault entry the last item.